**Q: How many containers make up a Claude MCP tunnel, and what URL does Claude end up calling?**

Two containers form the tunnel stack in the Docker Compose quickstart for MCP tunnels on Claude Platform (research preview): the proxy, defined as the `mcp-proxy` service, and `cloudflared`. You will see a third service, `hello-mcp`, but that is the sample MCP server running beside the stack, not part of it.

With everything up, Claude reaches the sample server at:

```
https://echo.<your-tunnel-domain>/mcp
```

Replace `<your-tunnel-domain>` with the Domain shown for your tunnel in the Claude Console, which looks like `abcd1234.tunnel.anthropic.com`. Nothing has to listen on a public port for that address to work.